**`allowManagedHooksOnly` and plugin monitors**

The Claude Code setting `allowManagedHooksOnly`, which can be placed only in an organization's managed settings, affects plugin monitors as well as hooks. When it is `true`, a plugin's monitors do not start unless managed settings force-enable that plugin, which they do through the `enabledPlugins` key. Blocking monitors from other plugins in this way requires Claude Code v2.1.310 or later.

```json
{
  "allowManagedHooksOnly": true
}
```